Seven statistical traps can undermine an analysis: time ranges cherry-picked to favor a particular narrative, look-ahead bias, multiple testing or cherry-picking of significant results, averages disproportionately affected by outliers, samples too small for reliable conclusions, correlation passed off as causation with no supporting evidence, and Simpson's paradox. These seven make up the "Other Statistical Traps" list in `/validate-data`, a skill of the Data Analyst plugin that Anthropic publishes in its knowledge-work-plugins repository on GitHub.